Priya runs the release tooling at a logistics company. Her build system already issues signed identity tokens to its jobs, and she wants those jobs to get access to Anthropic based on that identity, with the setup kept in code.

The Anthropic Terraform provider, which is in public beta, handles this with the `anthropic_federation_rule` resource. It is an authorization rule that binds an external OIDC (OpenID Connect) identity to Anthropic. The rule evaluates its match conditions and mints an OAuth access token for the resolved target, the identity the token acts as.

Each minted token is scoped to a single workspace where the rule is enabled. If Priya enables the rule for more than one workspace, the token still covers only one, and the caller chooses which workspace at exchange time.